# Test plan for a product-research feature that uses web fetch

This plan covers a feature that sends Messages API requests to `claude-opus-5-6` with Claude's web fetch tool, which retrieves webpage and PDF content on the server side. The base definition is:

```json
{"type": "web_fetch_20250910", "name": "web_fetch", "max_uses": 2}
```

**Case A: a link is supplied.** The prompt is "Summarize this article:" followed by a URL. Expect a fetch, since the request identifies one page.

**Case B: a resource is named without a link.** The prompt asks about a particular vendor's pricing page and gives no URL. Enable the web search tool alongside web fetch. Expect the model to find the page by searching and then fetch it. Fetching a resource by name alone depends on web search being present.

**Case C: an open-ended question.** The prompt is "What are best practices for REST API design?" Expect a direct answer and no fetch, because no specific page is referenced.

**Case D: direct calls go over the limit.** Supply three URLs and ask for a comparison. If the model makes a third direct call, its `web_fetch_tool_result` should be an error carrying `max_uses_exceeded`.

**Case E: calls from code go over the limit.** Switch `type` to `web_fetch_20260318`, which lets the model filter content by running code. When that code calls web fetch more often than `max_uses` permits, expect the code execution run itself to end with an error.

**Case F: the organization has disabled the tool.** Have an admin turn web fetch off on the Capabilities page of the Claude Console, then repeat Case A. Expect a 400 `invalid_request_error` saying that web fetch is not enabled.